**Writing good `source` and `title` values for `search_result` blocks**

The `source` and `title` fields of a Claude API `search_result` block are carried into each citation of that result. For `source`, use a clear, permanent URL and keep the format the same across the application. For `title`, choose wording that is descriptive and accurately reflects the content. Formatting should also stay consistent from one result to the next.

```json
{
  "type": "search_result",
  "source": "https://docs.company.com/pricing",
  "title": "Pricing Plans",
  "content": [{ "type": "text", "text": "Acme Dashboard is available on the Starter plan." }],
  "citations": { "enabled": true }
}
```